Previews call for low resolution and final output calls for high resolution when getting images out of a PDF. That is one of two image-extraction tips in the advanced reference of Anthropic's pdf skill, REFERENCE.md in the anthropics/skills repository. The other tip concerns the choice between rendering whole pages and extracting images with a dedicated tool, and the reference states that the much faster of the two is `pdfimages`.